A QA tester named Bashir finds a version identifier in a months-old log line. The bug report he is chasing depends on that particular version of a list, so he wants to look it up directly instead of scanning the whole history.

The identifier belongs to an eligibility list in the beta User Profiles API of the Claude API. The Get Eligibility List endpoint reads one version:

```
GET /v1/user_profiles/eligibility_lists/{eligibility_list_id}
```

Bashir replaces `{eligibility_list_id}` with the ID from the log. Only platforms that Anthropic has approved for this can call the endpoint, so the lookup depends on his platform having that approval.

Two neighboring endpoints do related jobs under the same approval condition. `GET /v1/user_profiles/eligibility_lists` lists the versions, newest first, and adding `/content` to the single-version path downloads that version's file.